**Indicators for Claude Code CI/CD integration**

The AI-native SDLC playbook names two indicators for judging Claude Code's integration into CI/CD. The leading indicator is the share of pipeline failures triaged without paging a human, drawn from the CI/CD pipeline logs. The lagging indicator is the set of DevOps Research and Assessment (DORA) measures, which the CI system and deployment tooling already emit.